**Q: How can we tell if agentic coding made delivery faster? I'd like measures that are about speed specifically.**

Three indicators in Anthropic's article "How to scale agentic coding across your engineering organization" address delivery speed. Sprint throughput suits teams with established DevOps practices, which can correlate the timing of adoption with changes in feature delivery speed. Task completion time compares how long standard tasks take before and after implementation, and the article says this granular view shows where agentic coding provides the most value. Migration velocity tracks the time required to modernize legacy systems; faster migrations, the article notes, free engineering resources for other priorities.